**Supplying a tax number before finishing a paid Claude signup**

To have your tax number recorded as part of buying a Claude Pro, Max or Ultra subscription, begin with the address, since the address comes first in the sequence. If it is eligible for tax purposes, a further input is revealed, and your number goes there. Check what you typed, because you can continue signing up when the ID has been entered correctly. The input in question is the optional field for your Tax or VAT ID.